**From 10, 4 and 9 to 7.66**

Three test questions sent to Claude produced responses graded 10, 4 and 9 in the worked example of the Claude Academy course on Claude with Amazon Bedrock. To describe the prompt as a whole, those individual grades were averaged, giving 7.66. Averaging the grader's scores across every response is how a prompt eval workflow arrives at its overall performance metric for a given version of the prompt.